**Q: No web search in my session. Can Claude for Manufacturing onboarding just give me the vendor's MCP URL from memory?**

No. The connector options step of the `onboarding` skill forbids answering from memory, on the grounds that "a URL recalled rather than found is an invented one."

The skill says that sessions without web search are common in Cowork and in scheduled runs. When a system has no row in the plugin's registry of known systems and search is not available, the step tells Claude to say that search is unavailable and to answer with this wording: "not in our registry — check your vendor's docs for an MCP server".